**Asking Claude for a slide deck from Go**

*My app should produce slide presentations through the Claude API. Does Anthropic supply something for that, and how would I name it in Go?*

Anthropic provides an Agent Skill with the id `"pptx"`, usable for a request like "Create a 3-slide presentation on X". The Anthropic Go SDK describes a skill with an `anthropic.SkillParams` entry. Set `Type` to `anthropic.SkillParamsTypeAnthropic` for an Anthropic-provided skill, `SkillID` to the skill's id, and `Version` through `anthropic.String`:

```go
skills := []anthropic.SkillParams{
    {Type: anthropic.SkillParamsTypeAnthropic, SkillID: "pptx", Version: anthropic.String("latest")},
}
```

Load the slice on the non-beta `client.Messages.New` by setting the `Container` union's `OfContainers` to `&anthropic.ContainerParams{Skills: skills}`. Include a code execution tool in the same request, because skills require one.